**My agent only learns which integrations it needs partway through a job. Can it pick up tools late on the Claude API without losing the prompt cache?**

Yes, through tool search. Editing the tool list yourself is the thing to avoid, because adding or removing tools mid-session invalidates the prompt cache. With tool search, Claude searches the available tool set and loads the schemas it finds relevant. Those definitions are appended rather than swapped in for existing ones, so the prefix that is already cached is preserved. An agent that realizes at step ten that it needs a calendar tool can discover it that way, while the earlier part of the prompt stays as it was.